**Same wait handling, weaker effect after switching models**

A team moves its async tools agent on the Claude Messages API to Claude Fable 5 and keeps its code for answering `wait` calls unchanged. It shouldn't expect the same benefit from one measure that aims to get Claude's replies and reports delivered. On any model, and even with a user-messaging tool declared, Claude can still put text directly before a `wait` call, so delivery is more likely but never certain. The measure that works less well on Claude Fable 5 is the recommended text for a wait call's answer.